**Q: We run a docs MCP server and a search MCP server internally. Can one tunnel expose both to Claude, and what hostnames do they get?**

One tunnel handles both. In the Anthropic Helm chart for MCP tunnels (research preview on Claude Platform), `gateway.config.routes` in `values.yaml` takes one entry per upstream MCP server. Each entry maps a name to an address, and the server must be running and reachable from the cluster there:

```yaml
gateway:
  config:
    routes:
      docs: http://docs-mcp.internal:8080
      search: http://search-mcp.internal:8080
```

The route name becomes the prefix on your tunnel domain. Claude reaches these two servers at `docs.<your-tunnel-domain>` and `search.<your-tunnel-domain>`.